# Migration Checklist: Moving a Compacting Workload from Anthropic-Hosted to Azure-Hosted Foundry

A move between the two Microsoft Foundry hosting options can change whether a Claude model supports threshold compaction, the beta Messages API feature that automatically summarizes older context when input tokens reach a trigger. Compare the lists before switching.

## Starting point: Microsoft Foundry (hosted on Anthropic)

Seventeen models support the feature here, in beta, through the Messages API: Claude Fable 5.2, Claude Mythos 5.2, Claude Fable 5.1, Claude Mythos 5.1, Claude Fable 5, Claude Mythos 5, Claude Opus 5.6, Claude Opus 5.5, Claude Opus 5, Claude Opus 4.8, Claude Opus 4.7, Claude Opus 4.6, Claude Sonnet 5.6, Claude Sonnet 5.5, Claude Sonnet 5, Claude Sonnet 4.6 and Claude Haiku 5.5. Claude Models on Google Cloud (Google managed) has an identical list.

## Destination: Microsoft Foundry (hosted on Azure)

Support is again beta and again through the Messages API, but it narrows to seven models.

| Family | Supported on Azure hosting | Listed only for Anthropic hosting |
| --- | --- | --- |
| Fable | None | 5.2, 5.1, 5 |
| Mythos | None | 5.2, 5.1, 5 |
| Opus | 5.5, 5, 4.8 | 5.6, 4.7, 4.6 |
| Sonnet | 5.6, 5.5, 5 | 4.6 |
| Haiku | 5.5 | None |

## Items to tick off

- Record the exact model version of every workload that uses compaction.
- Do not judge support by version number. Claude Sonnet 5.6 is supported with Azure hosting, while Claude Opus 5.6 is not.
- For any of the ten models in the right-hand column, either stay on Anthropic hosting or select a model from the middle column.
- Workloads on the seven shared models, such as Claude Opus 4.8, have threshold compaction under both hosting options.